**Q: So here's my situation. I asked our network team to let Anthropic's IP addresses through to our MCP server, and they said no to inbound traffic. I still want my Claude agent to use that server. What now?**

Use an MCP tunnel. Being unable to allow inbound traffic from Anthropic's IP addresses is one of the reasons to choose this feature. A tunnel gives Claude a path to a Model Context Protocol (MCP) server in your private network, and its connections start from inside that network. Your network team therefore doesn't have to add inbound rules to the firewall.

For an agent built on Claude Platform with the Messages API or Claude Managed Agents, MCP tunnels are in research preview, so request access to the preview first.